**Beta header reference: project tags in the Claude Admin API**

The value `ce-project-tags-2026-10-09` unlocks the Admin API endpoints for project tags, a Claude Platform feature in beta. It belongs on each request, reads and writes alike, and sending it once doesn't cover later calls. Leave it off and the endpoints aren't available to that request, so the API answers with a `404` error. A missing header is one of three causes of a `404` on every request. The other two are an Admin API key for a parent organization and an organization without access to project tags.